**Keeping chat components live in the Claude Agent SDK email agent demo**

For React components in the email agent's chat to follow changes in stored UI state, an undated design proposal plans work on both ends. Over the socket, the server would broadcast UI state templates on connect, broadcast component templates, send state update and component instance messages, and handle component lifecycle and component actions. On the client, it calls for a loader for custom components, a subscription system for UI state, an in-chat renderer, interactive actions and a panel system. These still-unchecked items form the checklist phases named WebSocket Integration and Frontend.